**Which direction skill usage is sorted**

Ranking skills by a metric puts the highest values first by default, while the endpoint's own sort column, skill name, runs ascending. To override either default on the Claude API's `GET /v1/organizations/analytics/skills` (Claude Enterprise, `read:analytics` scope), pass `asc` or `desc` in the `order` parameter. It affects the `order_by` field, or the default field if none is named. With `group_by[]` or a `product`, `rbac_group_id` or `user_id` filter in the request, both `order_by` and a lone `order` are rejected with 400.

```http
GET /v1/organizations/analytics/skills?date=2026-03-02&order_by=invocation_count&order=asc
```